The legacy Anthropic Workbench, and playground in the Claude Console that came after it, both produce API usage with no associated API key. In the usage report of the legacy Usage and Cost API (`/v1/organizations/usage_report/messages`, for Claude Console organizations), that usage has `api_key_id` set to `null`. The value stays `null` even when the report is grouped by the API key dimension.